"Make It Systematic" is Intuition Pump #1, the first of the ideation prompts in the scientific-problem-selection skill of Anthropic's Bio-Research plugin. Its prompt reads: "Take any one-off perturbation or measurement and make it systematic." Three examples illustrate it. Instead of mutating one enzyme, measure kinetic parameters across an entire enzyme family. Instead of making one CRISPR mutant, run a genome-wide screen with transcriptomic readout. Instead of imaging one condition, perform high-throughput imaging across thousands of conditions.